**`HKLM\SOFTWARE\Policies\Claude` (Windows)**

`HKLM\SOFTWARE\Policies\Claude` is the Windows registry location for the values of a Claude Desktop policy, the settings that a device management tool installs on each computer. Anthropic's sample for Claude Enterprise organizations running Cowork (local mode) under the HIPAA configuration writes four values there, all of them strings:

```reg
Windows Registry Editor Version 5.00

[HKEY_LOCAL_MACHINE\SOFTWARE\Policies\Claude]
"forceLoginOrgUUID"="xxxxxxxx-xxxx-xxxx-xxxx-xxxxxxxxxxxx"
"isLocalDevMcpEnabled"="false"
"isDesktopExtensionEnabled"="false"
"otlpContentCapture"="[]"
```

The placeholder in `forceLoginOrgUUID` marks where the organization ID goes.